Marisol's bot posts purchase requests to her print shop's Zoom chat, each with an Approve button. Managers click it and nothing happens, because she hasn't yet written the part that reacts.

The Zoom plugin's `build-zoom-team-chat-app` skill, kept in Anthropic's `knowledge-work-plugins` repository, has a pattern for this. A click on a chatbot button triggers the `interactive_message_actions` webhook event, so her webhook handler needs a case for it. That case reads `actionItem`, `toJid` and `accountId` from the payload. It checks `actionItem.value` to learn which button was pressed, for example `'approve'`, and then replies through `sendChatbotMessage`, passing `toJid`, `accountId` and a `body` containing a message component.

```javascript
// Webhook handler
case 'interactive_message_actions': {
  const { actionItem, toJid, accountId } = payload;
  
  if (actionItem.value === 'approve') {
    await sendChatbotMessage(toJid, accountId, {
      body: [{ type: 'message', text: '✅ Approved!' }]
    });
  }
}
```

Her Approve button must carry `approve` as its `value` for the check to match.